**Where do I see the branch and path of an attached repository?**

*My Managed Agents session has a GitHub repo attached. I figured the response from fetching that resource would have a plain `branch` field. Does it?*

The example response of the Claude API's beta Get Session Resource endpoint has no top-level `branch` key. The branch appears inside a `checkout` object, next to `mount_path` and `url`. These are the relevant fields:

```json
{
  "mount_path": "/workspace/example-repo",
  "url": "https://github.com/example-org/example-repo",
  "checkout": {
    "name": "main",
    "type": "branch"
  }
}
```

In that example `checkout.type` is `"branch"` and `checkout.name` is `"main"`. The `url` value is the repository's GitHub address, and the mount path is `/workspace/example-repo`.